Unsaved work can be lost when a user deletes a Claude Desktop SSH remote session (version 19.28495.1 or later) whose folder came from the host's `WorktreeCreate` hook, because a host-side hook may then delete the folder. Claude Desktop skips that step for a Git worktree with uncommitted changes, but a folder outside Git has no such check. There, only the deleting hook itself can guard the files, so the host's `WorktreeRemove` hook should end with an error whenever unsaved work is present.